**Claude Code usage with no hard stop**

Some Claude Code setups never halt with a usage-limit message. Work continues, and every token used is charged to an account as it is consumed. That behavior comes from signing in with an API key, which may come from Console, Bedrock, Vertex, or Microsoft Foundry. The bill goes to the matching Console or cloud account on a pay-as-you-go basis, so spending is worth watching: the `/cost` command reports the running spend of the current session.